**I set `certificate_pem` to the path of our full-chain PEM file and the Claude apps gateway won't boot. What am I missing?**

Two things need fixing. First, `private_key_pem` and `certificate_pem` in the `oidc.client_assertion` block of `gateway.yaml` expect the PEM contents, not a path. Load mounted files with the `${file:/path}` form:

```yaml
  client_assertion:
    private_key_pem: ${file:/etc/gateway/idp-client.key}
    certificate_pem: ${file:/etc/gateway/idp-client.crt}
```

Second, drop the chain. The Claude apps gateway refuses to start unless `certificate_pem` holds exactly one PEM certificate, without the rest of its chain, and that certificate's public key matches `private_key_pem`. The block is used with `token_endpoint_auth_method: private_key_jwt` for certificate client authentication and requires v2.1.284 or later.